"Agent Skills: Transform Claude from Assistant to Specialized Agent" is an Anthropic webinar available on demand. It is billed as a technical deep dive into Agent Skills, which are reusable workflows that turn Claude into a specialist for particular tasks. The featured speaker is Marius Buleandra, a member of Anthropic's Applied AI team who is also a former YC founder.